Accurate interpretation of trial data is the reason given for filling in source documents neatly and legibly. For each participant enrolled, data are recorded on hardcopy study visit worksheets, which act as source document worksheets. Whatever the electronic case report form (eCRF) derives from source documents should match what those documents hold. All of this is customizable sample language from the "Data Collection and Management Responsibilities" part of the NIH/FDA protocol template in Anthropic's anthropics/healthcare repository.